Tool confirmation is one of two things to check when a Claude Managed Agents (beta) session on a self-hosted sandbox is `idle` with the stop reason `requires_action` and a custom tool call has produced no result. The call may be waiting for you to confirm it. If confirmation isn't what it needs, the remaining cause is that the tool has nothing behind it: no worker and no client serves that tool.